Ravi, a developer at an accounting firm, wants an agent to pull text from PDF statements. His draft instructions begin by explaining that PDF is a common file format containing text and images, and that a library is needed to read it.

In an Agent Skill's `SKILL.md` file, that opening is too verbose, because the agent already knows what PDFs are. A better version jumps to what the agent wouldn't know on its own, namely which tool to use and the fallback, then gives a short Python example:

````markdown
## Extract PDF text

Use pdfplumber for text extraction. For scanned documents, fall back to
pdf2image with pytesseract.

```python
import pdfplumber

with pdfplumber.open("file.pdf") as pdf:
    text = pdf.pages[0].extract_text()
```
````

Ravi replaces his explanatory paragraph with this text, which names pdfplumber as the default and pdf2image with pytesseract for scans.